A supervisor at a law school clinic can have their own intake questions, red flags and good-fit criteria used in place of generic defaults by keeping a guide for a practice area. In Anthropic's legal-clinic plugin (repository anthropics/claude-for-legal), that guide sits at `~/.claude/plugins/config/claude-for-legal/legal-clinic/guides/<practice-area>.md`. Since the file name contains the practice area, an intake that starts before the area is known needs a second look for the guide after routing. Both instructions to Claude, preferring the guide when it exists and re-checking after routing, come from the `/legal-clinic:client-intake` skill.